Keeping the closing text report of `/claude-api hillclimb` short means leaving out individual case results for the Claude-powered app and pointing to them instead. A reviewer who follows the pointer gets transcripts when the full viewer was built, or trace files when the lite version was built, along with the case-by-case detail. The file that the text report points at is `report.html`, regenerated one last time when the loop finishes.